A telemetry owner at a hospital supply distributor runs a shared collector that sorts incoming traces by team and environment. Traces from the Claude Office add-in need those labels too, and she wants to add them once for every span.

The manifest key `otlp_resource_attributes`, available through the `claude-for-msft-365-install` plugin, adds attributes to the OpenTelemetry Resource on every span. It is meant for collectors that require specific resource attributes for routing or attribution. The value follows the `key1=value1,key2=value2` format of the standard `OTEL_RESOURCE_ATTRIBUTES` variable, for example:

```text
team.name=platform,deployment.environment=prod
```

She doesn't have to supply `service.name`, `service.version` or `git.sha`, because the add-in sets those three already. The values she provides are merged on top of them.